**I administer Claude Code for our org. I listed one claude.ai connector by name in `deniedMcpServers`, assuming that would take out every connector pointing at the same URL. Another one at that address is still visible. Why?**

Your assumption no longer holds as of Claude Code 2.1.330 (November 20, 2026). That release changed name entries in `deniedMcpServers`, the deny list for MCP servers, so that they hide only the claude.ai connector you named. Other connectors that share its URL are not hidden by a name entry.

To block all connectors at that address, deny the exact URL. A name entry remains the right choice when you want to hide a single connector and leave the others at the same URL alone.